People who signed up for an AI Fluency course in Claude Academy while Anthropic's discernment study was in the field found an invitation in their registration email. It offered a research conversation that they were free to skip, that paid nothing, and that stood apart from their enrollment in the course. Every registrant in that window got the note. Those who accepted formed the self-selected sample behind "How people check Claude's work", Anthropic's Education Report of September 2026 on how people vet Claude's accuracy.